An Anthropic SDK client for Claude in Microsoft Foundry can learn where to send requests in one of two ways. You can give it just the Foundry resource name, say `example-resource`, and let it build `https://example-resource.services.ai.azure.com/anthropic/` from the template `https://{resource}.services.ai.azure.com/anthropic/`. Or you can write out the complete base URL yourself. The short form is the `resource` parameter and the long form is `base_url`; since they exclude each other, set only one.